In `--comprehensive` mode, the `update` skill of the productivity plugin in anthropics/knowledge-work-plugins adds a step that scans activity sources. Claude gathers data from whichever MCP sources are available. For chat, it searches recent messages and reads active channels. For email, it searches sent messages. For documents, it lists recently touched docs, and for the calendar it lists both recent and upcoming events.